**Payer rules as a limit on procedure coding**

Payer rules do not appear in clinical documentation, and this sets a boundary for a skill that codes from that documentation. For that stated reason, payer-specific code substitutions, MUE units, NCCI bundling edits and modifiers all fall outside what Anthropic's Claude for Healthcare plugin covers in its CPT and HCPCS Level II skill. The exclusion is listed in the README of that skill, `procedure-coding`, in the anthropics/healthcare repository.